Personal connectors are the connectors on your own claude.ai account. In Claude Tag, Claude working in Slack, they apply in a one-to-one DM, which runs on that account. Claude can also use them in a channel, under two conditions: the task is your own, and you have allowed it first. Without that permission, a channel session works with the service-account connections an admin set for the channel.